**Dropping one trigger from a task that has several**

Suppose a Claude Code cloud scheduled task runs nightly, reacts to pull requests and accepts API calls, and any one match starts it. Stopping the nightly run or the GitHub reaction takes two clicks: the trigger's trash icon, which appears when there are at least two triggers, followed by **Save changes**. Ending the API calls works differently, through deleting the API trigger's token. Such changes are possible at any time, and they happen in the edit dialog's **Trigger** row. The feature, formerly called routines, is in research preview.